Minutes before sending a new stock report to her director, an analyst wants one quick pass to decide whether it can go out. The quality checklist of the initiating-coverage skill, in the equity-research plugin of Anthropic's anthropics/financial-services repository, has an eight-item pre-delivery final check for initiation reports:

1. Both the DOCX report and the XLS model are created.
2. The DOCX is 30-50 pages.
3. 25-35 actual PNG/JPG charts are embedded.
4. 12-20 comprehensive tables are included.
5. The length is 10,000-15,000 words.
6. 3-5 hyperlinks are tested and all work.
7. 10 spot-checked numbers match between DOCX and XLS.
8. Page 1 carries the "INITIATING COVERAGE" header.

The rule that follows is strict: "If ANY item fails, DO NOT DELIVER. Go back and fix." One broken link is enough to hold the report.